The Similar marks check in the memo from Anthropic's ip-legal clearance skill (claude-for-legal repository) lists the sources searched with dates, then the scope: classes, jurisdictions, exact versus fuzzy matching, and whether a design search was done. It names the adjacent word families swept, meaning substitutes a competitor might pick when the direct mark is unavailable, as confirmed with the user. A table follows:

```markdown
| Mark | Source | Classes / G&S | Owner | Status | First use | Note |
```

The note says why each mark matters. Any family not swept is listed explicitly as an input to the full professional search, not silently skipped.